Three cases describe how an MCP authorization response is judged against the issuer saved before redirecting. If `iss` is present, it is compared with the saved issuer whether or not the server advertises support. If `iss` is absent and the server's metadata sets `authorization_response_iss_parameter_supported: true`, the response is rejected. If it is absent and support is not advertised, the absence does not cause rejection. This logic is shared by the Go SDK and TypeScript SDK reference implementations of SEP-2468, the Model Context Protocol proposal created 2026-03-25.